**I'd like reviewers to browse a skill's version history on Claude Platform on AWS without pulling its contents. Is there a narrower permission for versions?**

There isn't. Version reads and content downloads are authorized by the same IAM action, `GetSkill`, which covers four routes:

```text
GET /v1/skills/{id}
GET /v1/skills/{id}/versions
GET /v1/skills/{id}/versions/{version}
GET /v1/skills/{id}/versions/{version}/content
```

The last route returns the skill's content, so granting `GetSkill` for version history also grants download of skill bytes. Read-only access includes that ability too. The one other read action for skills is `ListSkills`, which authorizes `GET /v1/skills` and none of the version routes.